**Where several supports for one task go**

Suppose Task 2 on a student worksheet calls for more than one support. They are combined into a single labeled block placed directly ahead of the task, with no other block in between, and the task text then arrives by its key from the `shared` registry. Putting the support below the task, or writing a second "Before Task 2" block, breaks the required order. This sequence of one scaffold at most and then the task is the strict ordering rule for tier documents in Anthropic's `k12-lesson-differentiation` skill.